**`mcpServers` under `networkPolicy.egress`**

`mcpServers`, reached as `networkPolicy.egress.mcpServers`, is a value at the top level of the Claude Enterprise MCP tunnel Helm chart's values. With the chart's egress policy on, a server that gets a new route must be added here too. The first entry has a side effect: it ends the default rule that allows all pods in the release's namespace. If the list is empty when you start, enter your other servers along with the new one.